**Q: Can Adspirer Search Ads help with keyword research, or is it only for launching campaigns?**

It covers research and diagnosis as well as launching. According to its Claude marketplace listing, the Adspirer Search Ads plugin can research Google keywords with live CPC (cost per click) and search volume. It can go through your search terms and add negative keywords, and it can look for wasted spend. The listing also says the plugin checks impression share and Quality Score. One detail to keep straight is that the keyword research with live CPC and volume is described for Google keywords specifically, even though the plugin as a whole works with both Google Ads and Microsoft Advertising.